**Making sure a tax payment is covered**

Two questions can follow a finished tax packet: whether the payment will clear when it is due, and whether collections have to fund it. The first maps to `cash-flow-snapshot` ("cash forecast") and the second to `invoice-chase` ("who owes me money"). Claude may suggest these alongside `/close-month`, but no more than three offers are allowed, and anything the owner turned down earlier in the same session is left out. These limits are set by tax-season-organizer, a skill in Anthropic's small-business plugin.